A museum educator brings Claude three jobs in one week: make a fresh talk for visiting schools, update last year's volunteer briefing, and find out what a colleague's old slides say.

The `pptx` skill in Anthropic's anthropics/skills repository handles each job differently, starting from the fact that a `.pptx` file is a ZIP archive of XML files. For the new talk, Claude writes a script with the `pptxgenjs` library and builds a structured deck (one based on a theme, layouts, placeholders and sections) unless the user asks for a quick throwaway. To edit the briefing, or to build from a template, the route is to unpack the file, edit `ppt/slides/slideN.xml`, and zip it again. For the colleague's slides, one script reads the content and another gives a visual grid:

```
python scripts/slide_text.py deck.pptx
python scripts/thumbnail.py deck.pptx
```